**Q: I'm new to Claude Code's deep links and want to pre-fill a fairly long prompt. How much text fits, and which terminal opens?**

A deep link is a `claude-cli://` URL, and the pre-filled prompt goes in its query:

```
claude-cli://open?q=…
```

Claude Code 2.1.85 extended these queries to support up to 5,000 characters. For long pre-filled prompts, it shows a "scroll to review" warning.

As for the terminal, since Claude Code 2.1.84 `claude-cli://` links open in your preferred terminal. Before that release they opened in whichever terminal happened to be first in the detection list.